**Closed a session window in Claude Desktop's Code tab by accident. Any undo?**

Go to the Code tab and press Cmd+Shift+T, or Ctrl+Shift+T on Windows and Linux. The shortcut reopens the session window that you just closed and restores its sessions and its layout, so you don't have to rebuild the arrangement by hand. A session window is the kind that you open with File > New Window.

Claude Desktop added this in v19.39161.4 (December 18, 2026). Third-party deployments, which run on a provider such as Amazon Bedrock, Vertex AI or Foundry, didn't get the shortcut in that version. If the keys do nothing, check your app version and whether your organization uses a third-party deployment.